**Worked Example: A Question and a Follow-Up Through Databricks Genie**

Suppose an analyst has added the Databricks Genie connector from the Claude marketplace and wants to know how orders varied by region last quarter. The steps below trace that hypothetical request using the behavior described in the connector's listing.

First, the question goes to Genie in plain language through `genie_ask`; `view_ask` is the other tool that can carry a question. Claude sends the natural-language question, and writing SQL is Genie's job. Genie also does the searching, across the company's structured data and its unstructured data.

What that search can reach has a limit. The listing says that Unity Catalog permissions are always enforced, so neither the analyst nor an agent can query data outside what they are allowed to access.

Next, `genie_poll_response` retrieves the response. The answer is grounded in the Genie ontology, and it includes deep links pointing back to the Databricks sources that were cited, which the analyst can use to reach those sources.

The analyst may then want the full data behind the regional figures. In that case `genie_get_query_result` fetches the full query dataset. If the response already settles the matter, this call is unnecessary, since it is meant for use only when needed.

Finally, the analyst asks, "And how does that compare with the quarter before?" The word "that" depends on the earlier exchange. Passing a conversation id lets this follow-up be asked in the same context as the original question about orders by region.